**My handler for Claude Managed Agents executes the function as soon as `agent.custom_tool_use` arrives. Anything wrong with that?**

It skips a check. A custom tool in Claude Managed Agents is one that your application runs itself, and the event that announces the call carries an `evaluated_permission` that you have to read first. The correct order is:

1. The agent emits an `agent.custom_tool_use` event.
2. Your application reads the event's `evaluated_permission`.
3. Only if the call is allowed, your application runs the tool.
4. Your application then sends the outcome back in a `user.custom_tool_result` event.

A handler that jumps from step 1 to step 3 would execute calls that were not allowed, so put the `evaluated_permission` check ahead of your function.